**The second model rejects a setting from the first request**

A data-analysis agent calls claude-opus-5-5 with `output_config.task_budget`. After a refusal, the fallback model rejects that value. The developer tries a smaller number, which breaks the match that the refusal's credit token requires.

In fallback credit, a Claude API beta, the way out depends on the beta that the refused request carried. A token from a request with `server-side-fallback-2026-07-01` lets the retry leave out `thinking`, `output_config.effort` or `output_config.task_budget` when the fallback model rejects that value. Remove the field. Don't substitute a value.

With any other token, a setting that the fallback model rejects leaves no valid retry, apart from effort and speed. The agent then retries without `fallback_credit_token`. Amazon Bedrock and Claude Models on Google Cloud (Google managed) return a 400 error for `server-side-fallback-2026-07-01`, so this removal rule isn't available there.